Picture an agent ten turns into a Claude API message thread (beta) that now wants server-side fallback for a single important request. A thread doesn't allow that mix. The fallback setting can't appear on some of a thread's requests and be missing from others, so a thread created without it should continue without it, and a thread created with it should repeat it on each turn. The field under this every-request-or-none rule is `fallbacks`.